**`start_page_number` and `end_page_number` in PDF citations**

`start_page_number` and `end_page_number` are the location fields in a Claude API citation for a PDF document. A citation links one of Claude's statements to supporting text in the file, and these two values say where that text is found. `start_page_number` marks where the cited text begins, and `end_page_number` marks where it ends. Citations into plain text sources do not use page numbers and give character positions instead.